A catering company has been sent a venue agreement, and its owner, Grace, would love for someone to simply tell her whether to sign. She also has a wedding quote to price and a quarter's paperwork due to her accountant.

The Claude Small Business plugin (Pro, Max, Ultra, Team or Enterprise plan) can do the preparation for all three. Its `contract-review` skill, one of the plugin's task instruction sets, writes a plain-English summary, a red-flag list and a marked-up redline. `proposal-builder` turns notes into a priced proposal, and `tax-season-organizer` calculates quarterly estimated taxes formatted for an accountant.

Claude prepares the work and shows what it found, but the big decisions remain with Grace and her professionals. What to charge, what to sign and what to send the accountant are their calls to make.